**I'm short on time today. If I take the quick setup for `regulatory-legal`, I can do the long version later, right?**

That's right. The `cold-start-interview` skill of the `regulatory-legal` plugin in anthropics/claude-for-legal asks whether you want a quick or a full setup. The quick one takes about 2 minutes and captures your role, practice setting and primary regulatory regime. The 15-minute full version adds your complete watchlist, materiality thresholds, feed cadence, policy library index and comment-period sources.

You can upgrade from quick to full at any time:

```
/regulatory-legal:cold-start-interview --full
```